**Searching the Claude API reference for "prefix check" finds nothing, but I keep seeing "conversation check." Are these two separate validations?**

They're one mechanism with two names. The prefix check verifies that what precedes a thinking block (`system`, `tools`, and every earlier message) still matches what was there when a model with preserved thinking, such as Claude Sonnet 5.6, produced the block. The Claude API reference calls this the conversation check. The 400 error uses the same vocabulary: when it says a block `is bound to a different conversation`, that block failed the prefix check. Treat the message as a cue to look for an edited system prompt, tool, or earlier message, or for a thinking block that was moved or left out from between others.